The team behind a property-management service in Rust has prepared a building inspection PDF for sending to Claude. What they lack is a handle: something their code can put into a later message to say "this is the file I mean."

The Files API supplies one. In the Anthropic Rust SDK, `client.files().upload(upload)` takes an `Upload` (the file plus its content type), sends it, and returns a file object. The `id` field of that object identifies the file in messages.

```rust
use anthropic::Upload;
use anthropic::types::messages::DocumentBlockParam;

let upload = Upload::from_path("report.pdf").await?.content_type("application/pdf");
let file = client.files().upload(upload).await?;
let block = DocumentBlockParam::from_file_id(&file.id);
```

Here `file.id` is passed by reference to build a document block, the piece of message content that points Claude at the inspection PDF. The upload call is async and works without a beta header.